An Enterprise organization may need an inventory of the pages its members have published from Claude Code, a copy of what one version of a page contains, or a way to remove a page. Those pages are called artifacts, and all three jobs (listing, downloading a version's content, and deleting) are handled through an API. They belong to the artifact endpoints of the Compliance API, which Enterprise plans can use.